**The resumed request in my Go loop sends the same model, tools and messages as the paused one. Anything else it has to carry?**

Possibly one more thing: a container ID. When you write the tool loop yourself with the Claude Go SDK and re-send a request, for instance to resume a turn that stopped with `pause_turn` (a server-side tool hit its iteration limit), look at whether any earlier response had a container. If one did, the re-sent request must include that container's ID. The rule isn't limited to the resume itself. Starting with the first response that has a container, its ID belongs on every later request the loop makes. Store the ID in a variable declared outside the `for` loop so each pass through `client.Messages.New` can use it.